**Worked example: narrowing the current Claude models for a large analysis job**

A team wants to send a 600K-token code archive to the Claude API and receive up to 100K tokens of analysis. Its organization has not been verified through Anthropic's verification programs. Which current recommended models remain candidates?

**Starting pool.** There are 18, all Active: three Claude Fable (5.2, 5.1, 5), three Claude Mythos (5.2, 5.1, 5), six Claude Opus (5.6, 5.5, 5, 4.8, 4.7, 4.6), four Claude Sonnet (5.6, 5.5, 5, 4.6) and two Claude Haiku (5.5, 4.5).

**Filter by size.** Claude Haiku 4.5 fails twice, since 600K exceeds its 200K context window and 100K exceeds its 64K output cap. The other 17 models take 1M tokens in and return up to 128K, so they stay.

**Filter by access.** The Mythos models would fit the job: `claude-mythos-5-2`, `claude-mythos-5-1` and `claude-mythos-5` (Claude Mythos 5.2, 5.1 and 5) each have 1M context and 128K max output. They are restricted to verified organizations, however, so this team drops all three.

**Result.** Fourteen candidates are left: three Fable, six Opus, four Sonnet and Claude Haiku 5.5. None is marked as verified-only. If the team decides to evaluate the Fable family, it uses the aliases (short model IDs) `claude-fable-5-2` for Claude Fable 5.2, `claude-fable-5-1` for Claude Fable 5.1 and `claude-fable-5` for Claude Fable 5, each with the same 1M and 128K limits.